Picture an agent that proposes a fix and then waits for a reviewer's reply. Most replies come quickly, roughly one in twenty takes longer than 5 minutes, and hardly any take over an hour. For that traffic pattern, the general recommendation on any Claude model is the 1-hour prompt cache duration. Check the model before settling, though. Claude Opus 5.5, Claude Sonnet 5.5, Claude Fable 5.1 and Claude Fable 5.2 have their own guidance, which takes precedence, because keeping the 5-minute cache warm with extra refresh requests can cost less on them.